# Worked example: teaching Claude how a team files issues

A product team has connected its issue tracker to Claude through an MCP connector, the component that gives Claude live data from another service. The team has its own conventions for new issues: which project they go in, which labels they carry and which template they use. A custom skill, a folder with a `SKILL.md` file of instructions, can teach Claude those conventions.

Priya begins by writing the task as one sentence: "File new issues in the team's issue tracker with the right project, labels, and template." She then lists what a well-filed issue looks like. Her sentence becomes the `description`, and her list becomes the instructions. She could also have asked Claude to draft it with the skill-creator skill and edited the output.

```markdown
---
name: file-issues
description: File new issues in the team's issue tracker with the right project, labels, and template.
---
1. Put new issues in the Mobile App project.
2. Add the label "bug" or "feature".
3. Use the headings Summary, Steps, and Expected result.
```

The skill and the connector divide the work. Access to the tracker comes from the connector. The skill tells Claude how to use that connector, but it can't reach the tracker itself.

Priya writes the skill once and shares it with two colleagues. Whenever a request from her or from either of them matches the description, Claude applies the same filing instructions.